Three kinds of tools keep prompting the user in a Claude Desktop on 3P task that otherwise runs without approvals: those that an administrator set to `"ask"`, those that the user set to **Always ask**, and write tools of a built-in connector for which no policy entry exists. Tools that the administrator set to `"blocked"` can't be used at all. These limits hold in the **Skip all approvals** mode, also called bypass permissions mode, available from Claude Desktop 20.3155.0.